A site maintainer for a credit union has to add Zoom's shared browsing code to a plain HTML help page and wants to know where it goes.

The customer side of the Zoom Cobrowse SDK loads from a CDN. The get-started guide in the Zoom plugin for Claude says to put this snippet in the page's `<head>` tag:

```html
<script type="module">
  const ZOOM_SDK_KEY = 'YOUR_SDK_KEY';
  
  (function (r, a, b, f, c, d) {
    r[f] = r[f] || {
      init: function () {
        r.ZoomCobrowseSDKInitArgs = arguments;
      },
    };
    var fragment = a.createDocumentFragment();
    function loadJs(url) {
      c = a.createElement(b);
      d = a.getElementsByTagName(b)[0];
      c.async = false;
      c.src = url;
      fragment.appendChild(c);
    }
    loadJs(
      `https://us01-zcb.zoom.us/static/resource/sdk/${ZOOM_SDK_KEY}/js/2.13.2`
    );
    d.parentNode.insertBefore(fragment, d);
  })(window, document, 'script', 'ZoomCobrowseSDK');
</script>
```

The snippet defines a `ZoomCobrowseSDK` global with a stub `init` that stores its arguments, then inserts a script loading version 2.13.2. He replaces `YOUR_SDK_KEY` with his public SDK Key, which becomes part of the URL.